Being a member of an older Claude Enterprise plan does not guarantee access to Claude Code, the command line tool for using Claude models in a terminal, so the seat type has to be checked first. Where the plan offers Standard and Premium seats under seat-based billing, the user needs Premium. Where it offers Chat seats alongside a combined option under usage-based billing, the user needs the one named Chat + Claude Code.